**Q: If the approver agent in Abo Fles spots a mismatch at the end of a task, it patches the code itself, doesn't it?**

No. The `abofles-approver` agent in the Abo Fles plugin is read-only, so its output is a verdict: PASS or FAIL, with evidence. The plugin's Claude marketplace listing places it on the Approve side, in the Fable workflow, and describes it as the final check before the receipt, the tally in real tokens and dollars that ends each task. For that check it compares the plan against the diff and against the replies from Verify and the reviewers.